**Q: After an incident we rename `inc-payments` to `postmortem-payments`. The Slack channel ID stays the same, so it keeps the bundle from our `inc-*` rule in Claude Tag, right?**

It doesn't. A Claude Tag channel rule matches a channel by its name, not its channel ID. Once the channel is renamed, it loses what rules matching only the old name gave it, so the bundle from `inc-*` goes away unless a rule matching the new name also grants it. The channel also gains the bundles of any rules that match the new name, such as one for `postmortem-*`.

As with other access changes, this takes full effect in new threads, so check the result in a fresh thread.